At least an hour a day once went to finding open meeting times at Blank Metal, where staff compared Google Calendar by hand with a locked-down Microsoft calendar. According to Elli Rader, the Chief Revenue Officer, one prompt listing the required people and the client's name now places holds on all their calendars and yields a bulleted availability list ready for an email. What does this work is a calendar automation that Rader built in Claude Cowork.